Four skills from the Zoom plugin are called for when building CRM communication workflows around Zoom Phone. One of them, `phone`, takes the primary role, and `zoom-oauth`, `zoom-rest-api`, and `zoom-webhooks` complete the set. This list comes from the plugin's use-case guide "Zoom Phone Smart Embed CRM Integration". The Zoom plugin itself is a partner-built Claude plugin for planning, building, and debugging Zoom integrations, published in the anthropics/knowledge-work-plugins GitHub repository.